**What `clear_tool_uses_20250919` won't clear, and the side effect**

`clear_tool_uses_20250919`, the tool result clearing strategy of context editing in the Claude Messages API, never removes an async tool call or any of its results, including once the call is over. Those retained results can keep the prompt above an `input_tokens` trigger, which is the default type. In that state, every new ordinary result can cause an older one to be cleared, and each clearing invalidates the prompt cache. Setting `clear_at_least` makes the clearing happen in larger batches.